**Q: I see both `speed-to-lead` and `/speed-to-lead` in Claude's Small Business plugin. Aren't those the same thing listed twice?**

They are different, and one contains the other. The `speed-to-lead` skill answers new inquiries fast with a reply and real meeting times, and it flags hot leads for you. Its default tools are Gmail, Google Calendar, HubSpot, Notion, RingEX Chat and Slack.

The `/speed-to-lead` command is the larger job. It answers new inquiries on nights and weekends and updates your CRM, and it gets there by running three skills: `speed-to-lead`, `outreach-composer` and `crm-autopilot`. Both come with the plugin, which needs a Pro, Max, Ultra, Team, or Enterprise plan.